With Resumable Messages, a beta feature that a Claude Messages API request has to enable, a stream that reaches `max_tokens` or the server timeout has its own handling. The stream ends with a stop reason. The client then inspects the `message_delta` event, and if a resumption token is present there, it can resume the stream. The token's presence should be checked each time. A server timeout does not always finish with a stop reason: in some cases it produces a `timeout_error`.